The customer-inquiry-intake skill in Anthropic's Claude for Manufacturing plugin sorts problem fields in a customer inquiry into two separate lists, which it calls registers. One register holds missing fields, meaning fields nobody stated. The other holds ambiguous fields, meaning fields on which two sources disagree. The skill's registers reference, `reference/registers.md`, says these two states get collapsed into "incomplete" everywhere else, and it claims that keeping them apart is most of the value of a structured intake.